**`network.stripResponseHeaders` in srt**

`network.stripResponseHeaders` is a list in the network configuration of the Anthropic Sandbox Runtime (srt) that names response headers the proxy never passes back to the sandboxed client. Names are matched case-insensitively, and the characters `-`, `_` and `.` are folded together during the comparison. It belongs to srt's request-rewriting options, which are read when the proxy starts.

```json
"stripResponseHeaders": ["set-cookie"]
```